Dmitri maintains the onboarding wiki for a platform engineering team. Different engineers ask for different Opus versions in Claude Code, and he wants one accurate table of what they can launch from the terminal.

Six Opus models are supported in Claude Code, each selected by its model ID:

| Model | Model ID |
|---|---|
| Opus 5.5 | `claude-opus-5-5` |
| Opus 5 | `claude-opus-5` |
| Opus 4.8 | `claude-opus-4-8` |
| Opus 4.7 | `claude-opus-4-7` |
| Opus 4.6 | `claude-opus-4-6` |
| Opus 4.5 | `claude-opus-4-5-20251101` |

Opus 4.5 is the only one of the six whose ID ends in a date. An engineer who wants Opus 4.8 for one terminal session starts Claude Code with the `--model` flag:

```bash
claude --model claude-opus-4-8
```

Any of these IDs can also be exported as `ANTHROPIC_MODEL` to become the default for future terminal sessions.